A small business owner who wants to know whom to phone today, what to say and when to make the calls has a dedicated skill in Anthropic's Small Business plugin. Four jobs come together in it: a ranking of the five leads most worth a call (produced by the `lead-triage` skill), talking points taken from past emails, time blocked on the calendar, and drafted follow-ups. That skill is named `call-list`, and its file sits in the anthropics/knowledge-work-plugins repository on GitHub.